Marisol plans weddings and keeps one Claude project for a couple's venue and another for their catering. When the guest count changes in the venue project, she wants that project to pass word to the catering one, so that she is not carrying the news across by hand.

The Claude changelog announces this under the heading "Projects can now message each other." Its wording is: "You can now let one project message your other projects." The user is the one who allows it, and the messages go to that same user's other projects. Marisol would therefore let her venue project message her catering project, since both are hers.

Two conditions apply. Messaging between projects is in beta, and it is offered on the Pro, Max, and Ultra plans, so Marisol needs to be on one of those three.